`effort` is returned as an object with a `type` key in the create-agent response of Claude Managed Agents (beta). In the example of a coding agent created with `model="claude-opus-5-6"`, the request sets neither effort nor speed, and the response fills both in:

```json
"model": {
  "id": "claude-opus-5-6",
  "effort": { "type": "medium" },
  "speed": "standard"
}
```

These values are the ones shown for `claude-opus-5-6` in that example.